Seeing 👀 on your `@claude review` comment doesn't prove that Code Review in Claude Code will review the pull request. The evidence to look for is a check run whose title reads **Code review queued...** or **Code review in progress...**, listed under the name **Claude Code Review**. A pull request that lacks that check run altogether has had no review started, and posting `@claude review` is the first thing to try.